**When should I parse tool input from a Claude stream?**

*I've got `input_json_delta` events coming from the Messages API. What's the right moment to turn them into arguments, and can I see fields earlier?*

Collect first, parse at the end. Each `input_json_delta` holds a `partial_json` fragment of the `tool_use` block's `input`. Join those strings in order, then parse the JSON when the block's `content_block_stop` event arrives. You can use a library such as Pydantic, which supports partial JSON parsing, or rely on the streaming helpers in the Anthropic SDK.

For early access, the helpers in the Python SDK and the TypeScript SDK go further: they expose the parsed `input` incrementally while it is still streaming. Parsing is separate from executing, so run the tool only when the stop reason is `tool_use`.